Moving a Zoom integration to a newer `@zoom/rivet` release calls for reading the changelog one version at a time, from the currently deployed version up to the target. Every upgrade is also an occasion to recheck all module constructors and their options, and when module or type names change, compatibility shims should stay in place. The Rivet SDK 5-Minute Preflight Runbook, part of the partner-built Zoom plugin in Anthropic's `anthropics/knowledge-work-plugins` repository, gives this upgrade guidance.